**Our Claude API eval says that a tiny wording change tanked the score. I'm about to write it up as an interesting model quirk. Any reason to hold off?**

Hold off until you have audited the eval. In practice, the most surprising eval results usually turn out to be bugs in the eval rather than facts about the model, so the eval is the first suspect. Look at its actual code, config and data: the cases, the harness that runs them, the grader that scores them, and how the metrics are measured. An hour of auditing up front routinely saves days of chasing phantom differences, meaning gaps in the scores that reflect the eval instead of real model behavior.